**Java Code Intelligence in Claude Code: The Java LSP (Eclipse JDT.LS) Plugin**

A language server is a program that analyzes code in a particular programming language and supplies information about that code to another tool. For Java, the Claude marketplace lists a plugin named Java LSP (Eclipse JDT.LS), found under the slug `jdtls-lsp`. Its role is to integrate the Eclipse JDT Language Server with Claude Code, giving Claude Code support for Java development. The listing sums it up as "Java language server (Eclipse JDT.LS) for code intelligence."

According to the marketplace listing, the plugin's code intelligence is real-time, and three of its features concern the code as it is written and read. Syntax error detection flags code that breaks Java's grammar. Code completion proposes how to finish what is being written, and it comes with Javadoc hovers, which surface Java documentation comments. Semantic highlighting marks up code according to its meaning.

A second group of features concerns navigation, or finding one's way through a Java codebase. The listing names three: type search, call hierarchy, and code outline. Type search locates a type such as a class, call hierarchy shows how methods call one another, and code outline lays out the structure of the code.

Taken together, these two groups describe what the Eclipse JDT Language Server contributes through `jdtls-lsp`: information about the code at hand, and ways to move among the parts of a Java project.